Changing the role a person holds in an organization on the Claude platform takes a `POST` to `/v1/organizations/users/{user_id}`, with that member's user ID filling the placeholder. In the beta organization Users API, this role-updating call is named Update User. Adding `/sign_out` to the end of the path gives a different endpoint, Sign Out User.